**Once a structured-output stream finishes, can I read `parsed_output` straight away? I'm calling `client.messages.stream()` with a Pydantic class in `anthropic` Python SDK 1.x.**

Check `stop_reason` first. Open the stream as a context manager with your class in `output_format`, call `get_final_message()` to get the completed message, and confirm that its `stop_reason` is `"end_turn"`. With any other stop reason there is no structured output, so raise an error before touching `parsed_output`.

```python
with client.messages.stream(..., output_format=Order) as stream:
    message = stream.get_final_message()
if message.stop_reason != "end_turn":
    raise RuntimeError(f"No structured output: {message.stop_reason}")
order = message.parsed_output
```

Here `Order` is the Pydantic model class. Pass the class and not a schema dict, because in 1.x `messages.stream()` raises `TypeError` for a dict in `output_format`.